Fourteen characters is the length to stay within when naming a criterion for display in a hillclimb `report.html`. Space in the legend is narrow, so the renderer cuts an overlong name short and adds an ellipsis. A long identifier is affected too, since a metric with no display name falls back to its `id`. The fix is a short value in the optional `label` field of the `Metric` object in the hillclimb/v2 `state.json`:

```json
{ "id": "instruction_following", "label": "Follows instr", "kind": "judge" }
```